Imagine an agent in Claude Managed Agents requests your custom `run_tests` tool, the call arrives with `evaluated_permission` equal to `"ask"`, and your user declines. Your code should not run the tests, and it has no tool result to send either. Exactly one event goes back to the session, pointing at the `agent.custom_tool_use` event's ID through `tool_use_id`. That event is a `user.tool_confirmation` whose `result` is `"deny"`. As a TypeScript object for the `events` array of `client.beta.sessions.events.send`:

```typescript
{ type: "user.tool_confirmation", tool_use_id: event.id, result: "deny" }
```